A balance of speed and quality is the trait that Anthropic named as distinguishing one of its April 15, 2025 launches for the Claude apps. By the company's account, comprehensive, high-quality answers arrive in minutes, and each thorough response comes with citations that are easy for the reader to check. The feature for which Anthropic made these claims is Claude's Research capability.